**I wrote 1920x1080 Zoom frames into `output.yuv`. I've heard ffplay can show a raw file like that directly. True?**

That's correct. For a raw YUV file of 1920x1080 frames captured with the Zoom Windows Meeting SDK, the Zoom plugin's raw video capture guide gives this playback command:

```bash
ffplay -f rawvideo -pixel_format yuv420p -video_size 1920x1080 -framerate 30 output.yuv
```

The command states the input format (`rawvideo`), the pixel format (`yuv420p`), the frame size (`1920x1080`) and the frame rate (`30`), followed by the file name. The file it plays is the kind the guide produces by appending each frame's Y (brightness) plane, then its U and V (color) planes.